Request count is not the only thing to check when packing Claude API work into one asynchronous submission. Suppose 30,000 prompts each carry a long document and add up to 400 MB. The count is far below the cap of 100,000 requests, yet the data exceeds the 256 MB allowed, so the job needs more than one submission. Both numbers are the per-batch limits of the Message Batches API (`POST /v1/messages/batches`).